**Code review question: which fields does the error reply for garbled streamed tool arguments need, and how should we generate it in Python?**

With fine-grained tool streaming (`eager_input_streaming`) on the Claude API, unparseable input goes back as a block with four fields: `type` set to `"tool_result"`, the call's `tool_use_id`, `is_error` set to `true`, and a `content` string holding a serialized `INVALID_JSON` wrapper.

```python
import json

raw_input = '{"city": "Par'  # accumulated string that failed to parse

error_result = {
    "type": "tool_result",
    "tool_use_id": "toolu_01A09q90qw90lq917835lq9",
    "is_error": True,
    "content": json.dumps({"INVALID_JSON": raw_input}),
}
```

Reject any version that glues the wrapper together from strings. A JSON library escapes the quotes and other special characters in the bad input correctly. This reply is not for a strict tool call whose block stays open; omit that call from the next request.